A platform engineer at a food delivery company uploads a support plugin by hand after every tagged build and wants CI to do it. His first attempt targets the marketplace that the company synchronizes from Git, and it goes nowhere.

The Plugins API, available to Claude Enterprise organizations, supports publishing from a release pipeline when these conditions hold:

- The plugin is organization-owned.
- It sits in a `manual` marketplace. A marketplace synchronized from Git accepts no uploads, which explains the failed attempt.
- The Enterprise Admin API key has both the `read:plugins` and `write:plugins` scopes. The pipeline uses `GET` requests to find marketplaces and read scan results, and `POST` requests to upload and choose versions.

With those in place, CI can upload each build with `POST /v1/organizations/plugins/{plugin_id}/versions` and decide when members are served it.